**What message threads save: upload time, not tokens**

Message threads, a Claude API beta that stores a conversation on the server, shrink the request a client uploads. They do not shrink what the model processes: Claude still reads the full conversation on every call. In the Claude Cookbook's latency test, published November 2, 2026 and run on Haiku 5.5 with prompt caching on, the cost was therefore the same with and without threads, even though the threaded requests were far smaller and the first token arrived sooner.